Moving a flashcard tutor from Python to TypeScript, a developer reaches the line that adds edited dictionary lookups to the conversation and wonders what its equivalent should be. Both versions call claude-opus-5-6 through the SDK tool runner, the beta helper that executes Claude's tool calls in a loop.

The line has no counterpart in the port. Python requires it: after you edit the result from `runner.generate_tool_call_response()`, this call adds your version and keeps the runner from appending the original.

```python
runner.append_messages(message, tool_response)
```

TypeScript's runner appends the assistant message and the tool response on its own, and the response it appends is the one you mutated. Fetch it with `await runner.generateToolResponse()`, change its blocks in place, and leave `pushMessages` out.

```typescript
block.cache_control = { type: "ephemeral" };
// no pushMessages call needed
```